**Giving Claude Tag access to Jira or Datadog**

To have Claude Tag (@claude) work with a service such as Jira or Datadog, a user installs that service's plugin, whose skills then activate automatically whenever they are relevant. The install commands are `claude plugin install jira@claude-tag-plugins` and `claude plugin install datadog@claude-tag-plugins`. One step has to come before either of them, which is adding the marketplace that the plugins come from:

```bash
claude plugin marketplace add anthropics/claude-tag-plugins
```

That marketplace is Anthropic's GitHub repository anthropics/claude-tag-plugins.